The 5 Whys section of the postmortem template in the incident-response skill (Anthropic's Engineering plugin) first asks why the symptom happened, then questions each cause in turn until the fifth answer is the root cause. Action items go in a table with action, owner, priority and due date.

```markdown
### 5 Whys
1. Why did [symptom]? → [Because...]
2. Why did [cause 1]? → [Because...]
3. Why did [cause 2]? → [Because...]
4. Why did [cause 3]? → [Because...]
5. Why did [cause 4]? → [Root cause]

### Action Items
| Action | Owner | Priority | Due Date |
|---|---|---|---|
| [Action] | [Person] | P0/P1/P2 | [Date] |
```